Skills in version 2.0 of Anthropic's Sales plugin act when the user asks. They can update CRM records, create email drafts or send email, post to chat and book meetings, always within the permissions of each connector (the link to an outside tool). A change that a skill suggests on its own is handled differently: it is shown to the user first, together with the evidence behind it.